Months ago, Ravi switched hooks off in his personal Claude Code settings and considered the matter closed. Today he ran `claude -p` in a vendor's sample repository, and one of its hooks executed anyway.

Setting `disableAllHooks` in user settings alone isn't enough. The repository's project settings take precedence over user settings and can set the key back to `false`. Settings-file hooks are also among the things Claude Code uses in a `claude -p` session even when the folder was never trusted.

To turn hooks off for one run in a repository you didn't write, pass the key on the command line:

```bash
claude -p --settings '{"disableAllHooks": true}'
```

The flag covers that run, so Ravi includes it each time he works non-interactively in the vendor's repository.